**My personal key is scoped to the organization, not a workspace. Any way to use it for agents in Terraform?**

There is: set `workspace_id` in the provider block. On the Claude API, the Anthropic Terraform provider can't manage Claude Managed Agents resources with an organization-scoped personal or service account key unless that argument is present.

```hcl
provider "anthropic" {
  organization_id = "00000000-0000-0000-0000-000000000000"
  workspace_id    = "wrkspc_00000000000000000000000"
}
```

The key then acts in the named workspace, and the provider stops with an error if the key can't use it. Setting `workspace_id` lifts only the Managed Agents limit. Service accounts, workspace service accounts and federation resources remain off limits to this kind of key and need an `org:admin` token.